**Q: We changed the agent's MCP server config while a consent request was pending. The user then finished, we sent accept, and the tool call came back as an error. Bug?**

That is the expected behavior in Claude Managed Agents on Amazon Bedrock (beta). Normally an `accept` answer to an `agent.mcp_elicitation` event (an MCP server asking a person to act) makes the service repeat the waiting tool call with the same input. The service does not make that call if, by then, any of these is true:

- The tool has been removed.
- The tool has been disabled.
- The `mcp_servers` entry of that name has changed.

In each case the tool call ends with an error result. If your change touched the entry named in the elicitation's `mcp_server_name`, that explains the error.